**Q: My `try`/`catch` around `$.prompt.submit` never fires when a prompt is refused, yet `$.command.run` throws. Is that expected in Claude Code mods?**

Yes, the two calls report a refusal differently. A refused `$.prompt.submit` resolves with `{ drop: '<reason>' }` and queues no prompt, so you have to inspect the result. A refused `$.command.run` rejects, and the error's message ends with the reason. After a user interruption, that reason is `the session was stopped and nobody has sent input since`.

For the prompt, read `drop`:

```javascript
const result = await $.prompt.submit({ text })
const reason = result?.drop ?? ''
```

For a call that rejects, such as `$.command.run`, catch the error and test its message instead:

```javascript
// in the catch (error) block
const message = String(error?.message ?? error)
const refused = message.includes('the session was stopped and nobody has sent input since')
```